Consider an agent on Claude Opus 5.6 whose test command needs 40 seconds. That exceeds the 15-second threshold, so the application sends a system message asking the model to make slow commands finish sooner. If another command passes 15 seconds less than a minute later, the application holds off, because the cap is one message per minute. Nothing is deleted afterward: every message sent stays in the conversation history. This is the timing for the slow-command reminder.